Anthropic's create-cowork-plugin skill gives implementation guidelines for agents, hooks and MCP configs in a Cowork plugin. An agent needs a description with `<example>` blocks that show its triggering conditions, plus a system prompt in the markdown body. Hooks config goes in `hooks/hooks.json`, and prompt-based (LLM-driven) hooks are preferred for complex logic. MCP configs go in `.mcp.json` at the plugin root, with required environment variables documented in the README.